Working late on a webinar analytics dashboard, Marcus has computed his signature and has the address from Zoom's webhook. His question is what to attach when he first opens the control connection. The Zoom plugin, a partner-built plugin in Anthropic's knowledge-work-plugins repository, answers it in its low-level RTMS connection example. The signaling WebSocket, which carries control messages, is opened to `server_urls` with two headers. `X-Zoom-RTMS-Stream-Id` holds the stream ID from the webhook, and `X-Zoom-RTMS-Signature` holds the HMAC-SHA256 signature.

```javascript
const signalingWs = new WebSocket(server_urls, {
  headers: {
    'X-Zoom-RTMS-Stream-Id': rtms_stream_id,
    'X-Zoom-RTMS-Signature': signature
  }
});
```

Here `WebSocket` comes from the Node.js `ws` module. Once the socket opens, the example goes on to send the handshake message.